# How to deploy a token helper for a managed MCP server across Windows, macOS, and Linux

These steps apply to Claude Desktop on 3P, where `managedMcpServers` lists the MCP servers that an organization deploys to its users.

1. **Write the helper.** Build an executable whose stdout is a flat JSON object of request headers. Use it for tokens, and keep the entry's `headers` key for values that aren't secret.
2. **Install it on every device.** Choose a folder that only administrators can change, because Claude Desktop runs the helper under each user's operating-system account. On Windows, use a folder under `C:\Program Files`.
3. **Write the paths.** The Windows path goes in `headersHelper`, in full and with its drive letter, not with a variable such as `%ProgramFiles%`. Double every backslash in JSON. The paths for the other systems go under `platformOverrides`, in which `darwin` stands for macOS.

```json
{
  "name": "ticketing",
  "transport": "http",
  "url": "https://tickets.example.corp/mcp",
  "headersHelper": "C:\\Program Files\\Corp\\corp-sso-token.exe",
  "platformOverrides": {
    "darwin": { "headersHelper": "/opt/corp/bin/corp-sso-token" },
    "linux": { "headersHelper": "/opt/corp/bin/corp-sso-token" }
  }
}
```

4. **Add arguments if the helper needs them.** `headersHelperArgs` is a list with no default. Each item is one argument, and the items are passed in order. If an item names a script, install that script in an administrator-only folder too.

Leave secrets out of `headersHelperArgs`, since the arguments appear in the app log and other processes on the device can see them. An app version that doesn't read this key runs the helper with no arguments at all.